**Questions people ask halfway through the AWS KMS Create key wizard**

These answers apply to a key made for customer-managed encryption keys (CMEK) on Claude Platform on AWS, the setup for organizations whose Claude Console sidebar shows **Account managed by AWS**. They assume you have already written the custom key policy that grants access to the service principal `aws-external-anthropic.amazonaws.com`.

*Which account and region should the console be in?*
Use the AWS account that hosts your Claude organization. Switch to the region of the workspace that the key will protect, then go to **Customer managed keys** and click **Create key**.

*What belongs on the Configure key step?*
Four options must be selected. **Key type** is Symmetric and **Key usage** is Encrypt and decrypt. Under **Advanced options**, **Key material origin** is KMS and **Regionality** is Single-Region key.

*Could a multi-Region key save work later?*
No. Anthropic rejects multi-Region keys when the key is added in the Claude Console.

*The wizard lists IAM roles as possible key administrators. Which one do I tick?*
None of them. The custom policy already gives your AWS account full admin control.

*Does Anthropic go under key users or Other AWS accounts?*
Neither. Select no key users and add nothing under **Other AWS accounts**, because the policy grants the access that is needed.

*Should my statements be merged into the policy the wizard shows?*
At **Edit key policy**, click **Edit** and replace the entire policy with yours. Click **Next**, then **Finish** on the review step. Afterward, open the new key and copy its ARN for the person who adds it in Claude.